**Q: My morning brief in Claude Duet got something wrong and I'd like the team to know. Is there a bug report form I have to hunt down?**

You can report it without leaving the conversation. Tell Claude Duet what happened in ordinary language, right in the chat, and it forwards your report to Anthropic's team. You might write, for example, "I want to report a problem: this morning's brief treated an old thread as urgent." The same route works during the research preview for general feedback as well as for issues, and a plain description of what happened is what it needs.